The outbox, in Anthropic's guide "Building always-on agents," is where an always-on agent's finished work waits to be delivered, so the user gets the outcome rather than a live stream of every step. It is a separate table of outgoing messages, analogous to the event inbox that holds incoming events. A dispatcher, usually a background service, parallels the worker that reads the inbox: it reads pending messages, decides what to deliver, and sends them. A request from a deferred tool call, which waits on user input, can go through the outbox or be shown directly in the interface.